**Q: Why would editing my Claude app's prompts and reference files pay off early in an eval loop and then stop paying, even though plenty of cases still fail?**

A: Content edits fix only one kind of failure. The analyze -> apply -> run loop in `/claude-api hillclimb` reads failing transcripts, changes the artifact (the thing being tuned), and reruns the eval. It assumes that the artifact caused each failure. Early on that mostly holds, since obvious content gaps are there to fill. Once those are filled, the remaining failures increasingly come from the grader, the harness that runs the cases, the way the artifact is structured, or plain run-to-run variance. Another content round can't move any of those, however good the writing is.